An application that bundles the TypeScript Agent SDK doesn't need the root entry to call `query()`, `startup()`, `tool()`, `createSdkMcpServer()`, `resolveSettings()` or `matchDeniedModels()`. The same holds for renaming, tagging, archiving or deleting sessions, and for using `AbortError`, the runtime constants or any of the SDK's types. All of these are available, on SDK v0.3.282 or later, from `@anthropic-ai/claude-agent-sdk/core`.